**A guard to put in front of a tool loop**

An agent loop that executes every tool call it finds in a Claude response needs a check first when Resumable Messages (beta) is enabled. If `stop_details` offers no `available` token, two `stop_reason` values mean that the calls stay unexecuted. One also requires discarding the whole response: that value is `schema_enforcement_failed`, and it occurs rarely. The other is `refusal`, where the client leaves the tool calls of the refused response alone.